**Q: We're planning to push collaboration updates over the Zoom Video SDK command channel. How fast can we send, how big can messages be, and will they all arrive?**

According to the Web command channel example in the Zoom plugin of Anthropic's knowledge-work-plugins repository, four limits apply to this channel for custom messages between participants. The maximum rate is 60 messages per second. The maximum message size is about 1KB, which the example gives as a recommendation. Reliability is best effort, so delivery is not guaranteed and you cannot assume that every command arrives. Scope is the same session only, which means a command never crosses into a different session.